**Reviewer's Reference Sheet: Counts and Checks for an Initiation Report**

A finished report from Task 5 (Report Assembly) of the initiating-coverage skill can be measured against the success criteria in that task's reference. The skill is part of the equity-research plugin in Anthropic's anthropics/financial-services repository.

| Item | Requirement |
|---|---|
| Pages | 30-50 (minimum 30) |
| Words | 10,000-15,000 (minimum 10,000) |
| Charts | 25-35, embedded |
| Tables | 12-20 |
| Format | DOCX, with no markdown syntax visible |
| Projection Assumptions | 2,000-3,000 words |
| Scenario Analysis | 1,500-2,000 words |
| Management bios | 300-400 words each for 3-4 key executives |

Word counts alone do not satisfy the two analytical sections. Projection Assumptions has to work through the forecast product by product and region by region. Scenario Analysis has to give specific parameters for each of the Bull, Base and Bear cases.

Four of the charts are mandatory. They are a stacked area chart of revenue by product, a stacked bar chart of revenue by geography, a heatmap of DCF (discounted cash flow) sensitivity and a valuation football field.

The remaining checks concern evidence. All citations must be clickable hyperlinks instead of plain-text URLs, and Claude is told to test multiple links to verify that they work. Every figure in the report is verified against the Excel financial model and must match it exactly. Skipping verification is itself a listed pitfall, and the reference says of it, "Quality check is NOT optional".